**Listing a tenant's compliance activities in the Claude API**

To read the compliance activities recorded for a tenant, a client calls the Compliance API operation named "Query compliance activities". Whose activities come back depends on the organization's structure: a caller whose organization has a parent is treated as belonging to that parent's tenant, while an organization without a parent is its own tenant. Results arrive in pages and accept filters. The operation is a GET request to `/v1/compliance/activities`.